**Getting Claude to follow your process**

Suppose your release notes have a set format, your contract reviews follow a checklist, or your weekly report is always done the same way, and you want Claude to work like that too. The need here is for Claude to do the task your way, which differs from needing access to a tool or data source, the job of an MCP connector. The feature that fits is a skill: written instructions that Claude loads when the task calls for them.